Four products qualify for the `live (supported)` state in Claude for Manufacturing: Microsoft 365, Oracle NetSuite, Infor M3 and Autodesk Fusion. A plant running something else, SolidWorks for CAD for instance, has that system recorded as `file`, and it becomes `live (custom)` once the `custom-connector` skill has connected it. The fourth possible state is `none`. These states are written one line per category, such as ERP, CAD, CMMS (maintenance management) and Documents, under the config profile's `### Systems` heading.